A payments operations manager at a fintech firm keeps hearing that a large competitor gave its whole staff an AI helper that reaches into company systems, and she wants to know what it runs on. Anthropic's case study on Block, the company behind Square, Cash App, Afterpay and other financial services, answers that. Block runs an internal deployment of its open source AI agent, codename goose, and Claude on the Databricks Data Intelligence Platform is the default model powering it. According to the case study, the setup serves employees across all roles, not only engineers. With it they interconnect internal tools and systems, analyze complex data, create SQL database queries without technical knowledge, and automate workflows. So the stack has three layers: goose as the agent, Claude as the model, and Databricks as the platform that serves it.